**Weather lookup tool inside a batched request: what format?**

*Each request in my Claude API Message Batch should offer a weather lookup tool. In Ruby it's a `BaseTool` subclass, and there's a `BaseModel` class called `Forecast` too. Do I drop the class names into `params`?*

That won't work. With the Claude Ruby SDK, the `params` of a batched request accept neither a `BaseTool` nor a `BaseModel` class, so any tool or schema has to be written out as a plain hash. Your classes are still useful, though: calling `.to_json_schema` on one returns its schema, which you then place in the hash you build.

```ruby
forecast_schema = Forecast.to_json_schema
```

Build the hashes first, then put them in each request's `params` when calling `client.messages.batches.create`.